The existence of a private GitHub repository isn't confirmed by the developer portal for Anthropic's directory to a person who can't see that repository. Three different problems therefore look the same when you validate a private plugin before agreeing to upload its source to Anthropic: no connected GitHub account, an account that can't see the repository, and an account that can't push to it. For all three, **Validate** returns just **Couldn’t find that repository, branch, tag, or commit**.